Ingrid supervises a long migration from her tablet. She wants to set the auto-compact window size and choose an advisor model without returning to her office terminal.

Both are possible over Remote Control, which drives a local Claude Code session from claude.ai/code or the Claude mobile app. From mobile and web, each command takes its value as an argument. `/autocompact` takes the window size and works from v2.1.221. `/advisor` takes the model, or `off` to turn the advisor off, and works from v2.1.260.

```text
/autocompact 500k
/advisor opus
/advisor off
```

The first line sets the window size, the second picks the advisor model, and the third turns the advisor off when she no longer wants it. Because the version thresholds differ, v2.1.221 is enough for `/autocompact` but not for `/advisor`.